An interface designer is sketching a settings menu for a language school's Windows video app. She asks the developer which spoken languages the captions can handle, so that the menu offers real choices instead of guesses.

The developer can print the list. The live transcription example for the Zoom Video SDK for Windows, included in the Zoom plugin in anthropics/knowledge-work-plugins, loops over the result of `TranscriptionManager::GetAvailableLanguages()` and outputs each language's ID and name:

```cpp
auto languages = transcriptionManager->GetAvailableLanguages();
for (auto lang : languages) {
    std::wcout << lang->getLTTLanguageID() << L": " 
               << lang->getLTTLanguageName() << std::endl;
}
```

`TranscriptionManager` is the example's wrapper class. Its `GetAvailableLanguages()` method collects the items returned by the SDK transcription helper's `getAvailableSpokenLanguages()` into a vector of `ILiveTranscriptionLanguage*`. Each item exposes `getLTTLanguageID()` and `getLTTLanguageName()`.